Getting three independent reviews and a test run on one code change can be arranged in a single Claude Managed Agents (beta) session. One agent writes the change, briefs three Concurrency reviewers and a Test writer in parallel, verifies the merged findings against the code, fixes, and requests a re-run. That agent is the Engineering lead, and the sequence lives in its `system` prompt, shortened here in Python:

```python
system="Make the change yourself. Then, in parallel, send the changed paths and invariants to three Concurrency reviewers and the module path and test command to Test writer. Merge and de-duplicate the reviewers' findings, check each against the code before acting on it, fix, and have Test writer re-run. Keep design decisions and the final summary for yourself."
```